**The routing script uses a short name for the proxy**

Years ago, someone at Gabriel's hospital wrote a PAC (proxy auto-configuration) script that names the proxy simply `proxy-server`. He worries that commands in Claude Desktop on 3P (third-party) tasks won't find it, because they run in the sandboxed shell, an isolated environment that evaluates the script itself on macOS and Windows.

The short name can stay. Inside the sandbox, a host name with no dot in it is looked up under the device's DNS search domains when the name alone doesn't resolve. If the device lists `example.com` as a search domain, `proxy-server` is looked up under it.

A name with a dot in it is looked up as written. A partial name such as `proxy-server.east` gets no search domain appended, so Gabriel checks that every dotted name in the script resolves on its own.